Wen builds internal tools for a game studio. She has a half-finished session that she started in Claude Code's Code Mode, and she wants to pick it up again in a setup where that mode is switched off. Will she be turned away?

Usually not, as of Claude Code 2.1.339. That release changed what happens when a Code Mode session is resumed where Code Mode is off. Instead of being refused, the session usually moves to the ordinary tools. The move is for good, so Wen should resume there only if she is content to leave Code Mode behind for that session. The changelog says "usually", which means the move isn't promised in every case.

For sessions that stay in Code Mode, 2.1.339 also added three features to it: Remote Control, the `/background` command and the `/fork` command.